# Anti-patterns when repairing MCP tunnel setup

The shortcuts below look reasonable during a setup failure on a Claude Enterprise MCP tunnel, and each has a correct alternative. Research preview tunnels follow these rules only on release 3.0.0 or later.

### Wiping state for a clean start

Deleting the `mcp-tunnel` Secret (Helm, Argo CD) or `data/` (Docker Compose) can throw away a certificate authority (CA) that is already on the tunnel. Setup keeps a CA that it finds, so leave both in place.

### Uninstalling the Helm release after any failure

Uninstalling fits one case: `helm history mcp-tunnel -n mcp-tunnel` shows only a failed revision 1. There, `helm uninstall mcp-tunnel -n mcp-tunnel` keeps the `mcp-tunnel` Secret, and you install the chart again. A failed upgrade calls for leaving the release installed and running the same `helm upgrade`.

### Running Docker Compose setup on whichever host is handy

On an added host, setup can add a second CA to the tunnel and replace that host's certificate. Run it only on the first host, from the deployment directory, and paste the setup token when asked:

```bash
(
  printf 'Setup token: '; read -rs API_TOKEN; echo
  export API_TOKEN
  docker compose run --rm -T -e API_TOKEN setup </dev/null
)
```

A successful log ends with `init completed successfully`.

### Revoking a misplaced credential on reflex

An API key or token that was stored as the setup token by mistake still works. Revoking it cuts off its other uses, so look for those before having it revoked. When it's a connect token that an install uses, replace the connect token instead. When it's another tunnel's setup token, it appears on that tunnel's page.